**A diagram with one box too few**

For a handover, a ferry operator's engineer sketches how Claude Enterprise reaches the timetable service. He draws a single box labeled "proxy" and notes that the company gateway, which decrypts outbound traffic, sees every timetable query. Both the box and the note are wrong.

An MCP tunnel install behind a gateway involves two separate proxies. One is the network's HTTP forward proxy, which the setup component and the tunnel client use to reach Anthropic. The other is `mcp-proxy`, which belongs to the tunnel stack itself.

The second box explains why the note must go. MCP requests and responses move in a second TLS session that runs between Anthropic and `mcp-proxy`, nested inside the connection that the forward proxy inspects. Inspection therefore doesn't expose their contents. It can expose tunnel tokens: the setup token, plus the connect token when all connections are inspected.